**How to gate a Claude Code tool call on one of its input parameters**

Claude Code can block a tool call, or prompt you about it, according to a parameter in the call's input. The rule format is `Tool(param:value)`.

1. **Choose deny or ask.** A deny rule blocks the call and an ask rule shows a permission prompt. Allow rules keep each tool's specifier syntax, because one acceptable parameter value wouldn't establish that the whole call is safe.
2. **Pick a top-level parameter.** The name must be a direct field of the tool's input, like `model` on the Agent tool. A field inside an object or array can't be named. For built-in tools, only string, number, and Boolean values can be matched.
3. **Write the value.** It has to equal the parameter's whole value unless you use `*`, which most tools accept as a wildcard for any sequence of characters. `Agent(isolation:*)`, for instance, matches any explicit isolation value. Whitespace around the colon makes no difference.
4. **Use one rule per parameter.** Gating on both `model` and `isolation` takes two rules.

```json
{
  "permissions": {
    "deny": [
      "Agent(model:opus)",
      "Agent(isolation:worktree)",
      "Bash(run_in_background:true)"
    ]
  }
}
```

These rules block Agent calls that request the Opus model tier, Agent calls that request a git worktree, and Bash calls that run in the background.

Account for omitted parameters as well. A parameter missing from the call is never matched, so even `Agent(model:*)` doesn't apply when `model` is unset.